The `/autocompact` command and the `--autocompact` flag in Claude Code share one set of rules for the auto-compact window size. The size must be 100K tokens or more, and three notations work:

```text
/autocompact 200000
/autocompact 500k
/autocompact 200
```

The first is a plain token count. The second uses a `k` or `M` suffix, with `1M` as another example. The third is a bare number between 100 and 1000, which is read as thousands, so `200` gives 200,000 tokens.